Imagine a coding assistant in Claude Managed Agents that should run once with a different tool set, while all its other sessions keep the usual one. Tools, like the model and the system prompt, are defined on the agent object (`Tools`, `Model` and `System` in the Anthropic Go SDK). A change limited to that one session is made when the session is started, by giving its `agent` parameter in the form called `agent_with_overrides`. The replacement values apply to that session only.